**What do we give up on Claude Platform by not picking a bucket for Safety Cases and Transcripts?**

Possibly your way of receiving Safety Cases. On Claude Platform, the **Safety Case and Transcript storage** setting in Enterprise Frontier Safeguards (EFS, in beta) is optional. With no bucket under it, your team gets Safety Cases only if your organization has access to the Safety Cases API, so check that before leaving it empty. The label **Not copied to your storage** under this setting means that Anthropic doesn't copy Transcripts (readable prompts and responses) or Safety Cases to your storage. The choice exists only on Claude Platform: EFS requires the setting on Claude Platform on AWS and on Claude Models on Google Cloud (Anthropic managed).